**I assumed deleting wasn't needed because Managed Agents sessions vanish when they end. Is that right, and where is the feature available?**

That assumption is wrong. Sessions in Claude Managed Agents are stateful resources, and their transcripts stick around until you delete them yourself. The feature is also not eligible for zero data retention (ZDR), with a single exception: self-hosted Managed Agents under Legacy ZDR.

As for availability, Claude Managed Agents is in beta on three platforms:

- the Claude API
- Claude Platform on AWS
- Claude Models on Google Cloud (Anthropic managed)

The beta header for it is `managed-agents-2026-04-01`.